To turn a typed formula into a graph that already has its key points worked out, Claude users can look to a marketplace plugin built for that job. Its listing says that zeros, high and low points, and crossings are calculated and then marked on the drawn graph. The plugin is called Graphing Calculator, and its page in the Claude marketplace is claude.com/marketplace/plugins/graphing-calculator.